Claude Data has two starting points for creating work from connected company data. One is any chat with Claude, where the user makes a request such as "Build a dashboard of this quarter's revenue by region." The other is the "Artifacts" tab: go there, select "Data," and describe what to make. Everything created with Claude Data is saved in the Artifacts tab.